Nikhil, a graduate student in public policy, is assembling a reading list of official government documents on a security approach he is comparing across countries. He needs titles and the offices that issued them.

Anthropic's guide "Zero Trust for AI Agents" includes a table of government Zero Trust guidance by country, which gives him five entries:

- Australia: "Guiding principles of Zero Trust", at homeaffairs.gov.au.
- United Kingdom: "Introduction to Zero Trust", at NCSC.gov.uk.
- United States: the Zero Trust Maturity Model from CISA.gov, the Zero-Trust Implementation Guides (ZIGs) from NSA.gov, and SP 800-207 from NIST.gov.

Australia and the United Kingdom each have one entry in the table, and the United States has three, from three different offices. The guide also notes that the US requires all federal agencies to adopt Zero Trust by 2027.